The Compliance API's reach, for a Claude Enterprise organization, spans six categories of data:

- activity
- chats
- files
- projects
- session transcripts
- users

The organization calls Anthropic's API to retrieve them after the fact, and the purpose is audit and export. Security, legal, and compliance teams are the intended audience.